**`unknown option` errors from an older `claude` binary in VS Code**

Failures with `unknown option` can occur when the Claude Code VS Code extension directly launches a `claude` binary that predates Claude Code v2.1.339. Such a binary mistakes the bundled binary's path, its first argument, for a prompt. The workaround for macOS and Linux is a shell script, marked executable, that discards argument one and forwards the others. Put the script's path, instead of the binary's, in `claudeCode.claudeProcessWrapper`.

```sh
#!/bin/sh
shift
/path/to/earlier/claude "$@"
```